# Two candidate configurations for a source-checking agent

A team building on Claude Managed Agents (beta) must verify a report against several hundred sources. Many-piece work of this kind fits dynamic workflows, where the agent writes a program that the server runs as a workflow run. A run's agents can operate simultaneously, which can shorten a long task compared with one agent working piece by piece. Both candidates use `multiagent_20261001`; neither that type nor advisor models are available on Amazon Bedrock. The session's agent uses `claude-opus-5-6`.

**Candidate A lists nothing.**

```json
{ "multiagent": { "type": "multiagent_20261001", "workflows": { "type": "enabled" } } }
```

With an empty roster, the workflow defines all of its agents inline. An inline agent takes the model of the agent the session runs, so every checker here uses `claude-opus-5-6`.

**Candidate B lists a checker and adds an advisor.**

```json
{
  "multiagent": {
    "type": "multiagent_20261001",
    "workflows": {
      "type": "enabled",
      "predefined_agents": [{ "type": "agent", "id": "agent_01Lm4cV8yQ2tNs7XbKdR5h" }]
    },
    "advisor": { "type": "enabled", "model": "claude-opus-5-6" }
  }
}
```

The listed agent was created beforehand with `claude-haiku-5-5`. Creating and listing an agent is how a run gets a second model. Runs may now use this agent, inline agents, or both, and the list has room for up to 20. Putting the checker in `subagents.predefined_agents` would not serve runs, since that is a separate list, also capped at 20, for delegation.

The advisor sits beside `workflows` and `subagents` in the one `multiagent` block, and each of the three is enabled or disabled on its own. It takes no agent list, only the required `model`.

**Choice.** The team wants some checkers on a different model, so it picks B.